Until now, the assistant at Darnell's bicycle parts store has only reported numbers to staff. He wants it to start proposing restocks and asks his developer whether that is a small addition. In the anthropics/commerce-agents reference, every merchant agent has the base tools `load_skill`, `apply_change`, `discard_change`, `save_memory`, `recall_memories` and `present_suggestions`.

Restocking comes from the `inventory-operations` flow and its `stage_inventory_action` tool, and this would be the agent's first flow with a `stage_*` tool. According to the commerce-builder plugin's `/add-commerce-flow` command, that first flow needs three more things: the backend's `apply_change` and `discard_change`, the guardrails, and the approval surface from the decision record, the `## Commerce agent decision record` section of the project's `CLAUDE.md`. The rules for these are in the commerce-merchant-operations skill.